**Vaults and credentials in Claude Managed Agents**

A vault, in Claude Managed Agents (beta), is a store for credentials that Anthropic manages on the developer's behalf. A credential is one individual secret kept inside a vault. The two terms describe a container and its contents: the vault is the container, and each credential is a single entry within it. The API paths follow the same relationship, with vaults at `/v1/vaults` and their credentials at `/v1/vaults/{vault_id}/credentials`.